**So I've got the Elixir LS plugin set up in Claude Code and I'm staring at an empty prompt. Any suggestions for what to ask first?**

The Claude marketplace listing for the Elixir LS plugin, which connects the ElixirLS language server to Claude Code, suggests three example prompts. The first is "Find all compiler warnings in this Phoenix project," which fits the real-time compiler diagnostics the plugin gives Claude Code access to. The second is "Refactor this GenServer module," and the third is "Explain what this Ecto changeset pipeline does." The plugin activates automatically when you work with Elixir files, and the language server runs in the background while you try them.